**Reveal Tunnel Token (Claude API, Tunnels API)**

Reveal Tunnel Token is an endpoint of the Claude API's Tunnels API, called as `POST /v1/tunnels/{tunnel_id}/reveal_token`. It reveals the connector token of the tunnel named in the path. A connector token is the value used to run a tunnel, and it must be treated as a credential. Because the Tunnels API is in research preview, the request needs the header `anthropic-beta: mcp-tunnels-2026-06-22`, and the endpoint may change without a deprecation period.